Someone who has just installed Anthropic's productivity plugin, or who wants Claude to learn the nicknames, acronyms and project codenames scattered through their todos, runs the `/start` command. The same command serves a user who wants working memory built from a task list they already keep. Behind it is the `start` skill, published in the anthropics/knowledge-work-plugins repository on GitHub, which sets up tasks and memory before opening the plugin's unified dashboard.